When a proposal draft lacks a credential, a reference, or a number, the missing item has to reach someone who can supply it. Anthropic's grant-rfp-writer skill (Small Business plugin) has Claude flag the spot and ask a precise question. The flag should identify the person able to answer, state the exact information required, and explain why the current placeholder falls short. The skill calls this a gap marker, and its sample begins with `[NEEDS RAY]`, the word NEEDS followed by the name of the person being asked.